AI Fluency for Scientists (beta), a Claude Academy course, is aimed at working scientists in the life sciences, whether they work at the bench, in computational research or in clinical settings. It assumes no experience with AI. Individual lessons run 2 to 7 minutes, and most of them are hands-on exercises carried out in Claude.